A newcomer to Claude for PowerPoint (also called Claude in PowerPoint) can see the basics in a 4-minute video. It shows how a prompt becomes a new deck, how slide content is edited, and how a presentation stays on-brand from its beginning. The video is hosted on Claude Academy, where its title is "Building a PowerPoint with Claude".